**Quick check: the Timebase Atlas plugin keeps everything inside Claude and sends nothing elsewhere, right?**

No. The Timebase Atlas plugin's listing on the Claude marketplace includes a component named Atlas, and that component carries the label "Sends data to another service." The label appears next to Atlas under the listing's "What's included" heading. Timebase Atlas itself is described there as a knowledge graph for industrial data, one that turns a plant's tags, rows and topics into a model. Anyone adding the plugin should therefore expect its Atlas component to pass data to a service outside Claude.